# How to check token usage for your current Claude Code session

1. Type `/usage` at the Claude Code prompt.
2. Find the **Session** heading. The block beneath it describes the session you are in.
3. Read the lines from top to bottom.

```text
Estimated cost:        $0.55
Total duration (API):  6m 20s
Total duration (wall): 6h 33m 10s
Total code changes:    0 lines added, 0 lines removed
Usage by model:
   claude-sonnet-4-6:  1.2k input, 5.3k output, 940.0k cache read, 50.0k cache write ($0.55)
```

The block gives a dollar estimate, two durations (API and wall), the lines of code added and removed, and a per-model breakdown. Here `claude-sonnet-4-6` has its input, output, cache read and cache write tokens listed, followed by its own dollar figure.

**Treat the dollar amount as an estimate.** Claude Code works it out on your machine by applying list price to the token counts, unless a `modelPricing` table (your organization's own rates, set by an administrator) is in effect. It is not authoritative billing.

**Check which kind of user you are.** The Session block reports API token usage and is meant for API users. If you are on Pro, Max or Ultra, `Estimated cost` is not your bill. Subscribers find plan usage bars, activity stats and a usage breakdown on the same screen.

**Note the number before you run `/clear`.** That command starts a new session and resets these totals, so the next session's cost begins at $0. Versions before v2.1.211 behaved differently: the totals carried across `/clear` and kept growing for as long as the Claude Code process ran.